**Q: My understanding is that Shopify Sales & CRO Skills - Automations.app can rework an existing on-page signup form as well as write a new one. Correct?**

Correct. The plugin's `shopify-embedded-forms` skill either improves or drafts an embedded signup form, the kind that sits within a page, and the form is tied to a verified Shopify storefront page. It addresses where the form is placed, field reduction (cutting down what visitors must fill in), the opt-in copy, and accessibility. The skill also covers measuring signup quality. It is one of the ten skills in this plugin, which is listed in the Claude marketplace.